**Q: People in other teams keep asking me what our /on-brand skill actually checks. Is there an easy way to show them?**

Ask Claude in Claude Cowork to publish a brand-compliance summary as an artifact, a page that others can view. With your brand folder selected, try:

```
Publish a one-page summary of what /on-brand enforces as an artifact for the whole company.
```

Anyone can then see exactly what the skill enforces today. Since guidelines change and the skill should change with them, ask Claude for the summary again whenever /on-brand is updated. That repeat request is how the summary comes to show the latest guidelines.